In a multiagent Claude Managed Agents session, `session.status_idled` fires as a webhook when the whole session pauses at its budget cap, and the stream's `session.status_idle` event then carries `stop_reason: budget_reached`. One exception applies. If another thread is waiting on a tool ask, that ask outranks the cap at the session level. The two names differ on purpose: `session.status_idled` belongs to the webhook namespace, and `session.status_idle` is an SSE event type.